# Questions and Answers on Reviewing an Agent System Prompt

These answers follow the system prompt design guide in the agent-development skill of plugin-dev, the toolkit for building Claude Code plugins.

**What should a finished prompt be like?**
It should be specific about what and how, structured in clear sections, complete across normal and edge cases, actionable through concrete steps, and testable against measurable standards. The guide's patterns are templates, to be customized for a domain and iterated on according to agent performance.

**What does a standard-size prompt contain?**
In about 1,000-2,000 words it covers a detailed role and expertise, 5-8 responsibilities, 8-12 process steps, quality standards, an output format and 3-5 edge cases.

**What counts as specific?**
"Look for security issues" is vague, while "Check for SQL injection by examining all database queries for parameterization" is specific. "Show where issues are" becomes "Provide file:line references for each finding", and "Rate the severity of issues" becomes "Categorize as critical (security), major (bugs), or minor (style)".

**Is there an example to compare against?**
The guide illustrates with a TypeScript type-safety agent. It identifies missing type annotations and improper 'any' usage and recommends improvements with examples. Its numbered process starts by reading files with the Read tool and ends by listing findings with file:line references. Its report has Summary, Issues Found and Recommendations sections.

**How is the prompt checked?**
The completeness test asks whether the prompt alone lets the agent handle typical tasks, the edge cases mentioned, error scenarios, unclear requirements, large or complex inputs, and empty or missing inputs. The clarity test asks whether another developer can understand the agent's purpose, whether the steps are clear and actionable, whether the output format is unambiguous and whether the quality standards are measurable.